**What a deployment check should and shouldn't declare**

An aquarium's visitor guide agent is moving its model calls to Amazon Bedrock on a self-hosted Claude Managed Agents server. The developer writes a release script that changes `inference.provider`, restarts the servers, and reports success when it sees a good sign in the log.

After the restart, this is the line to look for:

```text
level=INFO msg="upstream credential resolved" provider=bedrock
```

It means that the server found a credential for the named inference provider, the service that receives model calls. It doesn't prove that the account has a particular model enabled. If a model is missing, the problem appears as a `session.error` on the first turn that uses that model.

The script should treat the log line as a credential check only. To confirm model access, have it also run one turn with each model that the agents name and watch for `session.error`.